**Q: RNA filtering thresholds and gene count before MultiVI?**

In the scvi-tools skill of Anthropic's bio-research plugin, the MultiVI reference filters cells with `min_genes=200` and genes with `min_cells=3`. It then copies the counts into `layers["counts"]`, selects 4,000 highly variable genes (HVGs) from that layer using the `seurat_v3` flavor, and subsets the RNA object to those genes. The `batch_key="batch"` argument belongs in the HVG call if you have multiple batches. Here `mdata` is the MuData object holding both modalities and `sc` is scanpy.

```python
adata_rna = mdata.mod['rna'].copy()

sc.pp.filter_cells(adata_rna, min_genes=200)
sc.pp.filter_genes(adata_rna, min_cells=3)

adata_rna.layers["counts"] = adata_rna.X.copy()

sc.pp.highly_variable_genes(
    adata_rna,
    n_top_genes=4000,
    flavor="seurat_v3",
    layer="counts",
    batch_key="batch"  # If multiple batches
)

adata_rna = adata_rna[:, adata_rna.var['highly_variable']].copy()
```